The rendering code in a garden-center chatbot breaks on the first line of some answers. Its author assumed that every piece of Claude's reply would point back to a help article, yet an opening sentence such as "Here is what I found:" has nothing attached to it.

With the Claude API citations feature enabled, a response is split into text blocks, and not every block carries citations. Introductory or connecting text can arrive without any. The Claude Cookbook's Citations notebook, written with the Python `anthropic` SDK and `claude-sonnet-5-5`, guards against this by testing both that the attribute exists and that it holds something:

```python
formatted_text = ""
for content in response.content:
    if content.type == "text":
        text = content.text
        if hasattr(content, "citations") and content.citations:
            for citation in content.citations:
                print(citation.cited_text)
        formatted_text += text
```

Blocks that fail the check skip citation processing and are added to the output as plain text, so the answer stays complete.